**The "Add a comment" shortcut in Claude Docs**

Cmd+Option+M (Ctrl+Alt+M on Windows) opens the "Add a comment" box in Claude Docs, with focus already inside it. The steps are:

1. Select the text the comment is about.
2. Press the shortcut.
3. Type the comment, using Shift+Return for a new line and @ to mention someone.
4. Press Return to post it.

Once the comment is posted, focus moves to it. Escape, pressed inside the box, discards the draft and returns you to the text with your selection kept.